**When a submission can't be approved**

A reviewer in a Claude Enterprise organization may find that a submitted skill or plugin is not eligible for approval because it failed an automatic check for malicious content. The way forward lies with the author, who must correct the item and resubmit it. The check applies to each submitted version, including updates. It runs on Enterprise plans that have enabled Skill and plugin security scanning.